# Decision guide: where a self-hosted Agent Proxy credential value should live

Secret references are optional. You use one when you want a credential's value kept on the self-hosted Agent Proxy's side: you store the value there, add an entry for it to the proxy's secrets file, and give claude.ai the entry's id instead of the value.

**Can you save a reference at all?** The claude.ai custom connector form must show **Use secret references from your self-hosted agent proxy**. It does so when you can manage the whole organization (a wider permission than saving a reference needs), you're adding a credential to a Claude Tag bundle or replacing a bundle credential's secret, and a self-hosted environment in your organization has an Agent Proxy key that isn't revoked or expired.

**Is the proxy on a VM?** Either write each `file:` value on the proxy's machine in your own terminal, or keep the value in a cloud secret manager that the proxy reads.

**Is the proxy in Kubernetes?** Both `file:` and `env:` values come from Secrets:

| Value | How it reaches the proxy |
|---|---|
| `file:` | A Secret mounted read-only as a whole volume. A `subPath` mount doesn't update. |
| `env:` | `secretKeyRef` |

To create a Secret holding only a bearer value, run this in your own Bash terminal with the proxy's context and namespace filled in, and paste the token when it waits:

```bash
read -rs TOKEN && [ -n "$TOKEN" ] && printf 'Bearer %s' "$TOKEN" | kubectl --context '<context>' -n '<namespace>' create secret generic example-api-token --from-file=example-api-token=/dev/stdin; unset TOKEN
```

Keeping that Secret current calls for your own sync, in place of the root script for other secret managers.